Switching Voyage AI model families means switching methods as well as model names. Code that moves from a text embedding model to `voyage-multimodal-3.5` or `voyage-multimodal-3` must call `multimodal_embed()` instead of `embed()`. Code that moves to `voyage-context-4` or `voyage-context-3`, the models that give chunks vectors reflecting full document context, calls `contextualized_embed()`. Ranking a list of documents against a query goes through a reranker and `rerank()`. Only the plain text embedding models from Voyage AI by MongoDB, such as `voyage-4`, use `embed()`.